**Our organization has the HIPAA configuration applied, and I understood that means Claude Code always opens in Manual mode. Is that still so?**

Only on a specific range of versions. With the HIPAA configuration applied:

* On Claude Code v2.1.285 through v2.1.325, an eligible session starts in Manual mode by default.
* On v2.1.326 or later, terminal and VS Code sessions start in auto mode by default, where a classifier model reviews actions instead of prompting you.

To keep terminal sessions starting in Manual, set `permissions.defaultMode` to `default` (Manual's config value), for example in managed settings. An administrator can also remove auto mode with `permissions.disableAutoMode` and block `bypassPermissions` with `permissions.disableBypassPermissionsMode`, each set to `"disable"` in managed settings.